For Claude Tag Bundles, a connected GitHub organization on github.com has Claude's GitHub App installed and is also connected in claude.ai. On a GitHub Enterprise host that's set up in claude.ai, the organization qualifies when that host's GitHub App is installed in it. Personal accounts don't count, and suspended installations don't either. On both kinds of host, the App reaches the repositories that its installation covers. The definition applies in the Claude Tag API, a beta offered only to Claude Enterprise organizations.